# Pre-launch checklist: Anthropic-side settings for an Azure managed identity

Run through this list before an Azure workload goes live on the Claude API with Workload Identity Federation. Two Anthropic resources are under inspection: the federation issuer, which registers your Microsoft Entra tenant's issuer, and the federation rule, which matches claims in the Entra token. The list assumes v2.0 tokens.

**1. Compare the issuer with the expected shape.**

```json
{
  "name": "azure-prod-tenant",
  "issuer_url": "https://login.microsoftonline.com/<TENANT_ID>/v2.0",
  "jwks": { "type": "discovery" },
  "max_jwt_lifetime_seconds": 86400
}
```

**2. Confirm the lifetime was actually raised.** An issuer left at the 1-hour default turns away managed identity tokens. The symptom is an opaque `401` of type `authentication_error`, message `Authentication failed`. An issuer created by the Claude Console's **Connect workload** wizard (**Microsoft Entra** tile) starts at `7500` and also needs raising to `86400`.

**3. Check the audience against a real token.** Decode a token from the workload and make sure the rule's `match.audience` is exactly its `aud` value. For v2.0 tokens, that is the client ID GUID (`<APP_ID>`) of the app registration that represents the Claude API audience.

**4. Check the claims.** `match.claims` should contain `oid`, the managed identity's object ID, and `tid`, your tenant ID. Keeping the `oid` match tight limits which identities can exchange a token.

**5. Agree on the leak response.** Accepting tokens with an `86400`-second lifetime means a leaked Entra token stays exchangeable for longer than it would under a shorter limit. Record which rule serves the workload, because the response to a leaked token is to disable that federation rule.